Nothing about a desktop music-notation plug-in lives on the web: musicians download it, and the company behind it has never run a site for it. Now the company wants conservatories to connect their own Anthropic organizations so that each school pays for the Claude-powered arranging features, and the developer wonders whether a placeholder site is needed first.

It isn't, because Anthropic invoices this company for its API usage and the company buys no prepaid credits. Under this invoiced billing arrangement, a Linked billing app needs no homepage to publish, and the organization proves no domain, so there is no DNS record to add. Linked billing belongs to Claude Platform OAuth, which is in beta. One prerequisite remains: client authentication must be set up before an Admin clicks **Publish app** in the Claude Console. The app still starts in testing.